**Logging in HTTP-based MCP servers**

An HTTP-based Model Context Protocol (MCP) server can log to standard output without trouble, because that output doesn't interfere with HTTP responses. This sets it apart from a STDIO-based MCP server, which must never write to stdout: doing so corrupts the JSON-RPC messages and breaks the server. Whether stdout logging is acceptable therefore depends on which of the two kinds of server is being implemented.